A match-recap tool for an amateur football league streams Claude's write-ups through the Claude API C# SDK. Its developer appends every text fragment to a string, keeps a second buffer for tool arguments, and tracks why the reply ended in a few loose variables. The bookkeeping keeps growing.

None of it is needed. While streaming, the C# SDK builds the final `Message` itself, including the content, the tool inputs, the stop reason and the usage. A developer should not assemble that object by hand from deltas, the small incremental pieces a stream delivers.

If only the finished result matters, one call returns it:

```csharp
var message = await client.Messages.CreateStreaming(parameters).Aggregate();
```

If the app also handles events as they arrive, it collects them with `.CollectAsync(aggregator)` and a `MessageContentAggregator`, then calls `aggregator.Message()`. Only one of the two approaches should be used, because each pass over a stream sends a new request.